**Decision guide: how much control to keep over Claude's Gmail actions**

Claude's Gmail connector can send, reply to, and forward email, which is why Google's OAuth screen lists email sending permissions when you connect. How often Claude asks before acting depends on the mode and on your plan.

**Choose Manual if you want to approve every outgoing message yourself.** Outside Auto mode, Claude by default waits for your explicit approval before each send, reply, or forward.

**Choose Auto mode if you accept fewer prompts.** In Auto mode, those three actions can go ahead without asking you. Claude still stops when an automated check flags the action as risky or when your organization requires approval. That check is not perfect and can miss a risky action, which is the reason to prefer Manual when you want a personal review.

**Check with an owner on Team or Enterprise.** On those plans, owners decide whether members can allow email actions to run without being asked each time.

**Switch the connector off if you don't want it at all.** Owners and Primary Owners on Team and Enterprise plans can disable Google Workspace connectors for the whole organization in Organization settings > Connectors. Any individual can turn off specific tools from the chat interface.

**Know the limits in every mode.** Through Gmail, Claude reaches attachment metadata but cannot directly read attachment content. Some advanced Gmail filters may be unsupported, and performance can vary on large mailboxes.